An actionable eval audit finding is one specific enough for the eval's owner to act on, because it cites evidence: the file, function, case ID or transcript line involved. This applies when reviewing any eval that compares models, prompts or configurations on the Claude Platform. "Case 14's expected answer looks stale - the library changed its default in v3" meets the bar, since it names a case and a reason. "Some labels may be stale" does not, as it points at nothing the owner can open and check.